Halfway through a Go tool that summarises city council meeting minutes, a developer pastes in a line that hands an API key to the Claude client. The compiler does not recognise the name `option`, although everything beginning with `anthropic.` builds fine.

One import is missing. The Claude API Go SDK keeps its client options in a separate package from the main one. The path `"github.com/anthropics/anthropic-sdk-go/v2"` supplies the `anthropic` package, and `"github.com/anthropics/anthropic-sdk-go/v2/option"` supplies client options such as `option.WithAPIKey` and `option.WithHeader`. A file that uses those options imports both:

```go
import (
    "github.com/anthropics/anthropic-sdk-go/v2"
    "github.com/anthropics/anthropic-sdk-go/v2/option"
)

client := anthropic.NewClient(
    option.WithAPIKey("your-api-key"),
)
```

The explicit key shown here is meant only for cases where a specific key must be injected.